**`NonNullableUsage` (TypeScript Agent SDK)**

`NonNullableUsage` is derived from `Usage`, the token usage statistics type of the Claude Agent SDK for TypeScript. It removes `null` from every nullable field with one exception: `fallback_credit` keeps its original type and can remain `null`. The presence of `fallback_credit` on `Usage` depends on the installed version of `@anthropic-ai/sdk`, which introduced the field in 0.115.0.

```typescript
type NonNullableUsage = {
  [K in keyof Usage]: K extends "fallback_credit"
    ? Usage[K]
    : NonNullable<Usage[K]>;
};
```